**How much Claude can hold in mind in one chat**

There is a ceiling on how much content Claude can process and remember at one time within a single conversation. A useful comparison is working memory, which holds only so much at once. In Claude this capacity is called the context window, and the constraints that come from it are known as length limits. They concern the size of one chat, not a five-hour or weekly budget.